**Worked example: assigning credentials in a self-hosted Claude Managed Agents deployment**

A team runs self-hosted Claude Managed Agents, hosting both the service and the sandboxes. Its deployment has one server (`cma-server`), a web application that starts sessions through the SDK, two environments called build and reports, and a worker for each. A worker is a program that polls the server and runs the agent's shell and file tools. Model calls go through the team's own model gateway. The task is to decide which of the three credentials each component receives.

| Component | Credential | Reason |
| --- | --- | --- |
| Web application | Server API key | It sends requests to the server. |
| `ant` CLI and `cma-server-admin` | Server API key | Both also send requests to the server. |
| `cma-server` | Inference credential | It makes the model calls. |
| Worker for build | Environment key for build | It polls that environment's queue. |
| Worker for reports | Environment key for reports | It polls the other queue. |

The inference credential here is the token that the gateway accepts. Had the team kept the default provider, the Claude API, a Claude API key could serve, and a cloud provider's credential is another possible form. The gateway receives the conversation so far on each model call, including what went into each tool and what came back.

Two environment keys are needed because one key authenticates the work queue and sessions of just one environment. The team creates the environments and their keys with the admin CLI, `cma-server-admin`. The web application and the two workers never receive the gateway token, since the server is the component that calls the model.